The i2b2 2010 assertion classes include no label for a past or resolved finding. When three-axis output is projected onto those classes for benchmark scoring, such a finding comes out as `present`, `absent` or `possible`, according to its remaining axes. The value left without an i2b2 counterpart is `historical`, on the `temporality` axis of the clinical-note-extract skill in the healthcare plugin of Anthropic's anthropics/healthcare repository.